Claude for Financial Services Skills are six specialized Skills, currently in research preview, that give Claude targeted capabilities for common financial analysis, research, and document creation tasks. The six cover comps analysis with public/private peers, Discounted Cash Flow (DCF) modeling, initiating coverage research, strip profile/business overview creation, due diligence data pack creation, and earnings analysis. Each one carries the structure that a finance team already expects from a deliverable such as a comps table, a DCF model, or an earnings update, which leaves the professional's effort free for the judgment calls. Access is limited to Claude for Financial Services users who sign up on the waitlist.